**`A result arrived.`**

`A result arrived.` is the `content` that Anthropic recommends for the answer to a `wait` call when the same message carries a late result. A late result, in async tools on the Claude Messages API, is a further `tool_result` for a call first answered with `status: "running"`. The wording applies whether the late result is running or final. It tells Claude how the wait ended, and the API doesn't check it.

```json
{ "type": "tool_result", "tool_use_id": "toolu_02", "content": "A result arrived." }
```